Launch Radar, a managed-agent template in Anthropic's claude-for-legal repository, produces a weekly radar memo on upcoming product launches that may need legal attention. Its README says the agent does not replace the product counsel, and lists this as the thing a team especially doesn't get. The division of work is explicit: the agent triages, and a lawyer reviews, flags and decides. In the README's words, every "needs review" item in the memo "is a lead, not a verdict."